**Checking whether the tool needs building at all**

Felix, a data engineer, already runs Claude inside an agent framework in which it can execute code. He has set aside an afternoon to write a function that cuts out and enlarges parts of scanned charts so that small numbers become legible.

He may be able to skip it. The Claude Cookbook zoom-tool recipe notes that an agent able to run code will typically write its own crop-and-magnify script on demand, which is the same pattern, self-served. This is typical behavior and not a guarantee, so Felix can try his charts first and see whether the agent crops them itself.

The shortcut depends on code execution being available. Without it, the recipe's custom zoom tool applies: a function that takes absolute pixel coordinates, crops from the full-resolution original, and returns the region scaled up to the model's image budget.